Customers of an internet provider keep telling its support bot the same story: the router dropped out last month, it was replaced, and now it is failing again. Every new chat starts blank, so the bot suggests steps that were already tried.

The memory tool on Claude Platform persists state across conversations, while the agent's other tools do the work. It belongs in any long-running agent that must remember prior sessions, such as a support agent that recalls a customer's earlier issues or a project assistant that tracks decisions made last week. The Claude API declaration is:

```json
{
  "tools": [{ "type": "memory_20250818", "name": "memory" }]
}
```

The provider's developer adds the bot's other tools alongside `memory` in that same `tools` array, so Claude can both recall the router history and act on the new complaint.